Machine status, detergent stock and refund lookup: a laundromat chain has three internal tools for Claude, each on its own hostname. The developer's draft certificate names only the first, and its purpose field says client authentication.

Both points need fixing for an MCP tunnel in Claude Enterprise when the chain issues the server certificate. The Subject Alternative Name, which lists the names that a certificate covers, has two valid forms. One is a DNS name for each route's hostname, three entries in this case. The other is the wildcard `*.<your-tunnel-domain>`, which covers all routes. The purpose field is the `ExtendedKeyUsage` extension: it may be absent, but if present it must include `serverAuth`. Expecting a fourth tool soon, the developer picks the wildcard and adds `serverAuth` to the extension.